Dmitri is tracing a bug through a large monorepo on his laptop with Claude Code and a Fable model. He wants the conversation to grow as far as possible before it is compacted, and he has been starting fresh sessions to dodge that moment. Setting the auto-compact window, which is how full the context can get before Claude Code compacts, solves this directly. By default, current native 1M models such as the Fable models compact near 400K tokens. To use the full window on the current model, he runs:

```text
/autocompact 1M
```

Compaction then runs at about 967K tokens. On his own machine, the size is saved for later sessions on that model version, so a different version needs its own setting. A conversation left idle can still compact below that size unless he turns off idle compaction.